**Cleanup sequence in the Claude Cookbook memory guide**

The Claude Cookbook memory guide of April 24, 2026 removed its Claude Managed Agents (public beta) resources in a set order with the Anthropic Python SDK. It waited for each session to be idle using `wait_for_idle_status`, a helper imported from the notebook's `utilities` module. It then archived the sessions, deleted the memory store, and archived the agent and the environment. A shared catalog store, if one was created, also needed deleting with `client.beta.memory_stores.delete(catalog.id)`.

```python
wait_for_idle_status(client, session_one.id)
wait_for_idle_status(client, session_two.id)
client.beta.sessions.archive(session_one.id)
client.beta.sessions.archive(session_two.id)
client.beta.memory_stores.delete(store.id)
client.beta.agents.archive(agent.id)
client.beta.environments.archive(environment.id)
```